A written report explaining, analyzing, or synthesizing relevant legal authority is what a user gets back after a search across Westlaw's caselaw, statutes, and administrative decisions. According to the CoCounsel Legal plugin's `cocounsel-legal:deep-research` skill, the method is agentic and mirrors how human researchers work, applying Westlaw's proprietary tools systematically to Westlaw and Practical Law content. The service that the skill describes in these terms is Westlaw Deep Research.